The Claude Code team's guidance on maintaining code quality in loops holds that output quality depends on the system around the loop. It advises keeping the codebase clean, because Claude follows patterns and conventions that already exist there; giving Claude a way to verify its own work by encoding what good looks like in skills; and making framework and library docs easy to reach, since they have up-to-date best practices. When a result falls short, the team says to encode the fix so all future iterations improve, instead of stopping at the individual issue.